Product designer Samir wants to wipe everything that came over from his old computer and start the move again, since many chats lack their files. He assumes only the broken chats will disappear.

The **Remove** button next to an import, under **Import history** in **Settings > Import & export** of Claude Desktop on third-party (3P), deletes more than that, and it can't be undone. It deletes every session that the import brought, including anything Samir added since. It deletes the projects the import made, and the designs and slide decks it brought, along with his changes to them.

Some things remain. The deleted projects' folders stay on the computer, and sessions that Samir started in those projects stay in the app. In Claude Desktop 20.24353.0 or later, a project in which he started a session is kept.